A Binder Gauntlet session, according to the skill's guide in Anthropic's `anthropics/life-sciences` repository, sends three kinds of material to the model under the organisation's program terms. These are the user's prompts; the files Claude opens or writes, including target files, `TOOLS.md` (which tells Claude how to call each tool), job scripts, result tables, the report and the dossier; and any job output Claude reads. The design and prediction tools run on the user's own machine or cluster and make no network calls once their weights are in place. Cluster jobs need no egress.